`compactBeforeNextTurn()` is the TypeScript, Java and PHP method that tells the Claude SDK tool runner to perform on-demand compaction, a beta feature that replaces a conversation with a summary. Python spells it `compact_before_next_turn()`, Ruby `compact_before_next_turn`, and C# and Go `CompactBeforeNextTurn()`. The call doesn't interrupt work in progress. The runner lets the current turn and its tool calls complete, sends the compaction request, and swaps its history for the message that comes back. Create the runner with the `compact-2026-09-04` beta, since the runner won't add it.

```typescript
// runner was created with the compact-2026-09-04 beta
runner.compactBeforeNextTurn();
```